PowerPoint, Google Slides and PDF are the three formats named for exporting and downloading presentations in the Claude marketplace listing of one AI presentation plugin. The listing's wording is "export and download as PowerPoint, Google Slides, PDF, and more". A user who wants generated slides in any of those three formats can, by that listing's account, get them from SlidesGPT.